A sales director at a furniture manufacturer wants Claude to search the company's ticket tracker. She can't find any such option in Claude Enterprise, so she asks a colleague in finance and another in engineering, who hold different roles. Neither sees it. She assumes she needs a more senior role.

A different role won't help when the organization gate is closed. A connector, the link that gives Claude access to another application, first has to be available in the organization, and the organization gate controls exactly that. While it is shut, nobody sees the connector, regardless of role. An Owner or Primary Owner sets this gate by adding the connector to the organization, so the director's request has to reach one of them. Two more gates follow: her group's role must include the connector, and by default she must connect her own account.